**An annotated Claude Tag configuration file**

This HCL file uses Anthropic's Terraform provider to manage Claude in Slack through the Claude Tag API, a beta limited to Claude Enterprise organizations.

```hcl
data "anthropic_beta_claude_tag_slack_workspace" "main" {
  find_one_by = {
    slack_workspace_id = "T01ABCD2EFG" # (1)
  }
}

resource "anthropic_beta_claude_tag_slack_workspace" "main" {
  id = data.anthropic_beta_claude_tag_slack_workspace.main.id # (2)

  settings = {
    enabled = true # (3)
  }
}

resource "anthropic_beta_claude_tag_slack_channel" "releases" {
  slack = { # (4)
    workspace_id = "T01ABCD2EFG"
    channel_id   = "C0123456789"
  }

  settings = {
    enabled = true

    instructions = <<-EOT
      Summarize each release in three lines.
      Name the owning team first.
    EOT
  }
}
```

**(1)** The data source starts from the ID that Slack assigned to the workspace and finds Claude Tag's record of it.

**(2)** The workspace resource is addressed by Claude Tag's own `slws_` ID. Reading it from the data source saves you from copying it by hand.

**(3)** Claude turns on in every channel that has not set a value for itself. For a newly connected workspace, look at the Claude Tag spend limit before applying this line: Claude Tag has no monthly limit of its own until a person saves one in claude.ai.

**(4)** A channel resource goes back to Slack's IDs, one for the workspace and one for the channel. Claude Tag's channel ID, which begins with `slch_`, does not belong here; it is used in `import` blocks, as `slws_` IDs also are. Treat `slack` as fixed once applied. Pointing it at another channel is a replacement, and with deletion protection off it removes the first channel along with its sessions and memory, with no way back.

The `<<-EOT ... EOT` heredoc lets `instructions` span several lines. If the workspace or channel already holds stored settings, list the ones to keep, since the first apply irreversibly clears those left out.